Whenever a bug report mentions a warehouse part, Anders switches to the inventory system, copies the record and pastes it into Claude Code. He would like Claude to fetch the record itself when a part number comes up.

A Claude Code mod can give Claude a tool, which is something Claude calls, unlike a command that the user runs. The mod registers it with `$.tool.register` in a `session.start` hook, passing a name, a description and an input schema:

```javascript
on('session.start', async ($, e, next) => {
  await $.tool.register({
    name: 'part',
    description: 'Look up a warehouse part by its id and return its stock level',
    inputSchema: { type: 'object', properties: { id: { type: 'string' } }, required: ['id'] },
  })
  return next(e)
})
```

Claude decides when to call the tool from `description`. The `inputSchema` is a JSON Schema for the arguments Claude has to send, here one required string named `id`. A `tool.call` hook then handles each call.